Researchers in a pharmacology lab spend their evenings writing up results, and their manager can see them wearing out. She has only a few people to spare for an AI trial. Anthropic's "Enterprise AI Transformation Guide for Life Sciences" calls tools that turn research data, study protocols and clinical findings into structured documentation an ideal first investment. That documentation ranges from regulatory submissions to research reports. The guide gives two reasons: scientific writing accelerates existing workflows without altering scientific judgment, and it can start with a small team. Done well, the guide says, such a project reduces researcher burnout, returns time to actual science, and shows quick ROI (return on investment).